An admin who wants the same instructions in every channel of a Slack workspace can set them once on the workspace, and each channel picks them up along with whatever has been set for that channel alone. This works because settings in Claude Tag, Claude's second-generation Slack app, flow from broader levels to narrower ones. The levels are all of Slack, a workspace, and a channel; they are called scopes, and the behavior is downward inheritance.